**Which session field names the human?**

Ownership decides where a person's ID appears on a session in the Claude Compliance API. Local sessions and remote sessions owned by a user expose it as `user.id`. A remote session owned by an agent places a human's ID in `started_by_user.id`, provided one was recorded, so some of those sessions cannot be tied to a person this way. The value to compare against, which the Activity Feed, chat list and remote session list also accept, is the group member record's `user_id`.